Maintaining an existing Claude Code plugin that already stores slash commands as command files is the one situation in which the plugin-dev workflow says to keep that layout; new plugins should use `skills/<name>/SKILL.md` instead. For the maintenance case, each command's markdown needs a clear description, an argument-hint, and allowed-tools kept to the minimum necessary. Its instructions are aimed at Claude, and it comes with usage examples and tips. The older layout in question is the `commands/` directory, covered in Phase 5 of `/plugin-dev:create-plugin`.